# Code review: "Make Claude Code auto mode safer for pushes"

The author runs Claude Code in auto mode, where a classifier reviews tool calls in place of routine prompts. The change adds this rule to settings:

```json
{
  "permissions": {
    "ask": [
      "Bash(git push *)"
    ]
  }
}
```

It also adds `deploy/CLAUDE.md`, in a subdirectory of the working directory:

```markdown
never force push
```

**Comment 1: the motivation is correct.** By default, auto mode allows Claude to push to the working repository, default branch included, without asking. Some cases are already blocked, such as pushes carrying a secret and pull requests to another repository. Claude can also open pull requests in this repo when a task asks for one, so add `Bash(gh pr create *)` if those need a prompt as well.

**Comment 2: the rule has a gap.** It matches only commands beginning with `git push`. The forms `git -C <dir> push` and `git -c <key>=<value> push` are not checkpointed. A PreToolUse hook can inspect the full command text.

**Comment 3: move the instruction.** The classifier reads CLAUDE.md content loaded at launch. A subdirectory CLAUDE.md loads on demand, as a path-scoped rule does, and isn't added to that content. Put the line in the project-root CLAUDE.md so it steers both Claude and the classifier.

**Comment 4: on the planned follow-up.** You mentioned adding an `autoMode` block to `.claude/settings.json`. The classifier won't read it there or in `.claude/settings.local.json`, since a checked-in repo or build step could use those files to inject allow rules. Any block already in the local file should move to `~/.claude/settings.json`.